**Q: Did Anthropic share any numbers on how Claude's code review has affected its own team? I recall something about fewer reverts.**

You remember correctly. In its November 23, 2026 announcement of Claude Ship, its product for reviewing, fixing, and approving pull requests, Anthropic reported figures from the Claude Code team. From June to September, the number of merged pull requests more than doubled, while the share of pull requests that were reverted dropped by more than 40%. Anthropic attached a qualifier to these results: on that team, Claude's review is one layer of a broader process. The figures are Anthropic's own report about one team, where Claude's review was working alongside other layers.